**Worked example: reading the headline adoption figures**

Two headline numbers in the chapter "The current landscape" of Anthropic's 2026 State of AI Agents Report are aggregates. Unpacking them shows what each one counts.

**The 57% figure.** This is the share of organizations that used AI agents for multi-step workflows. It adds three survey responses:

- within a single department: 29%
- across functions or end-to-end processes: 16%
- operating autonomously on complex tasks with limited human oversight: 12%

The sum is 29 + 16 + 12 = 57. Organizations whose agents performed only single-step tasks, 10% of the total, are counted separately.

**The 86% figure.** More than 9 in 10 organizations used AI to assist with coding. The 86% is the group that had moved past experimentation and deployed AI coding agents for production code.

The report splits coding agent adoption by size in two places. Its summary compares enterprises at 91% with small and mid-sized businesses at 83%. Its survey table uses three segments for coding agents used across the software development lifecycle (SDLC): 73% at startups and SMBs, 86% at mid-market companies and 91% at enterprises. A citation should state which breakdown it uses.

**The non-users.** The same table records that 14% of organizations used no AI agents at all, coding or otherwise. By segment, that was 27% of startups and SMBs, 15% of mid-market companies and 9% of enterprises.